**What's the difference between `str_replace` and `insert` in Claude's text editor tool?**

Both are commands that a supported model such as `claude-opus-5-6` may use to modify a file after examining it, and they locate the edit differently. `str_replace` works by content: the request carries the old text and the new text to put in its place. `insert` works by position: it adds text at a specific line number. Here is a `str_replace` request that adds a missing colon:

```json
{
  "type": "tool_use",
  "id": "toolu_01A09q90qw90lq917835lq9",
  "name": "str_replace_based_edit_tool",
  "input": {
    "command": "str_replace",
    "path": "primes.py",
    "old_str": "for num in range(2, limit + 1)",
    "new_str": "for num in range(2, limit + 1):"
  }
}
```

`old_str` must match the file exactly, including whitespace and indentation. Your application applies either kind of edit.